**Anthropic's default setup for a long-running computer use agent**

Anthropic's suggested default for a long-running Claude computer use agent, published May 13, 2026, has three layers:

- **Prompt caching:** one cache breakpoint on the stable prefix and three on trailing tool results, cleared and re-placed each turn.
- **Cache-aware rolling buffer:** `keep_n = 3` (recent screenshots kept) and `interval = 25` (screenshots pruned per pass), replacing older screenshots with placeholders in batches.
- **Server-side compaction (beta):** automatic summarizing triggered around 150k input tokens with a custom prompt, plus a client-side truncation pass to keep the client's and server's views aligned.